Being approved once doesn't mean the status stays that way. An approval for Anthropic's beta Enterprise Frontier Safeguards program can end, and the company's application page in the Verification Portal then reads the same as it does for an application that Anthropic never approved. The way back depends on the page: with a stated time for reapplying, wait for it and use **Apply again**; without one, use **Contact support**. The label shown in both situations is **Not eligible yet**.